**Subagents for large reads in Claude Code**

A subagent in Claude Code does its work in a separate context window of its own. When you hand research to one, the contents of the files it reads remain in that window and never fill the main conversation's context. What returns to the main session is only a summary plus a small metadata trailer. Delegating large reads this way is one option for managing context before automatic compaction runs.